**List organization users: record shape**

`GET /v1/compliance/organizations/{org_uuid}/users` gives a paginated list of one organization's active members in the Claude Compliance API, ordered by join date ascending. It accepts `limit` (such as `limit=500`) and `page`, and the Compliance Access Key must hold `read:compliance_user_data`. A record looks like this:

```json
{
  "id": "user_01WxYzAbCdEfGhJkMnPqRsTu",
  "full_name": "Priya Sharma",
  "email": "priya@example.com",
  "organization_role": "admin",
  "created_at": "2025-06-01T10:00:00Z"
}
```